**`match.subject_prefix` (Claude API federation rules)**

In a Claude API federation rule, `match.subject_prefix` is compared with the `sub` claim of the verified JWT. Despite its name, the comparison is exact unless the value ends with `*`, which turns it into a prefix match. The value can be up to 1024 characters long. This example matches one exact subject:

```json
"match": {
  "subject_prefix": "repo:my-org/my-repo:ref:refs/heads/main"
}
```